**Q: If my code works, why does the MCP project care whether an AI helped write it?**

The Model Context Protocol (MCP) project gives two reasons, and both concern the people who review your contribution. First, leaving out AI assistance is considered disrespectful of reviewers' time. Second, when AI involvement is hidden, reviewers find it hard to judge how much scrutiny the change deserves. The requirement does not come from hostility to AI tools, since the MCP AI Contribution Policy encourages their use. Stating that AI helped, and to what extent, lets reviewers decide how closely to examine the work. Trivial changes such as spacing or typo fixes are exempt from disclosure.